**`forceLoginMethod`, `forceLoginOrgUUID` and cloud provider or profile sessions**

`forceLoginMethod` and `forceLoginOrgUUID` don't by themselves block Claude Code sessions that use a cloud provider such as Amazon Bedrock, an Anthropic profile, or a federation credential. These sessions are blocked only while one of the following is also on the machine:

- `ANTHROPIC_API_KEY`
- `ANTHROPIC_AUTH_TOKEN`
- an `apiKeyHelper` credential
- an API key saved by an earlier Claude Console login

Cloud provider sessions authenticate against the provider, and its access policies govern them. For profiles, the two keys make no check of which organization the profile belongs to.